A developer at a bike rental company asks for a price list to be copied from S3 to `/mnt/reference/prices.csv`, but the file never shows up in the sandbox. His session runs on Claude Managed Agents on Amazon Bedrock (beta API), where an `s3_object` resource copies one S3 object to the location given in `mount_path`, and `session.error` events report a failed copy.

The destination can break the copy in two ways. If the session's tools cannot write to that path, the copy fails with `s3_copy_error`; the remedy is a writable path, such as one under `/mnt/workspace`. If the path is on storage shared between sessions, it fails with `mount_path_conflict_error`. He changes the entry in `resources`:

```json
{
  "type": "s3_object",
  "mount_path": "/mnt/workspace/prices.csv",
  "region": "us-east-1",
  "s3_uri": "s3://bike-rental-data/prices.csv"
}
```